**Claimed the work, but where are my custom keys?**

*I set `input_file` in a session's metadata at creation. My launcher claims the work item, and I expected the key to ride along with it. Do I need to upgrade something?*

That is the expected behavior. In a Claude Managed Agents (beta) self-hosted environment, a work item is the unit that your worker claims from the environment's queue, and it carries the session's ID but not the session's `metadata`. Use the ID to look up the session from your spawn script or `--on-work` handler:

```
GET /v1/sessions/{session_id}
```

Read `metadata` (`Metadata` in C# and Go) from the retrieved session to get `input_file`. With the Python SDK poller, the session ID is available as `work.data.id`. Then stage the referenced file before any tool runs.